Two kinds of activity leave no span behind in a Claude Managed Agents session that uses async tools: a script, and a call without an event. If a team tries to measure how long a script stayed open by looking for the script's own span, there is none to read. The same holds for an eventless call. The feature with these limits is OpenTelemetry spans, which the Managed Agents beta (header `managed-agents-2026-04-01`) otherwise supports with async tools.